**`helm history`, `helm uninstall` and `setup.force` for MCP tunnel setup**

`helm history mcp-tunnel -n mcp-tunnel` shows whether the first install of a Claude Enterprise MCP tunnel failed. If it lists only a failed revision 1, run `helm uninstall mcp-tunnel -n mcp-tunnel`, which keeps the `mcp-tunnel` Secret, and install the chart again. After a failed upgrade, leave the release installed and repeat the same `helm upgrade`. Otherwise, leave it installed and apply the change; with your own certificate authority, add `--set setup.force=true` after `-f values.yaml` to run setup. Substitute another install name if you use one. Research preview tunnels need release 3.0.0 or later.